A math teacher has just finished teaching a standard and wants a very short check before moving on. His usual quizzes tell him who got an item wrong, but they leave him guessing about why and about what to do next.

The `k12-check-for-understanding` skill in the anthropics/k12-teacher-skills repository builds a formative check of 1–3 items for a math standard. Its distractors, meaning the wrong answer choices, are drawn from documented misconceptions. The skill also produces a teacher guide that routes each response to a next step, so whichever option a student picks, he can look it up and find what should follow.

The skill is described for math standards specifically. It is one of the four skills included with Claude for Teachers.